Meeting its obligations to protect sensitive data is the reason the venture capital firm Airtree has its IT and Security Manager provide continuing guidance to staff. That guidance is paired with training on responsible AI use, which every user completes. Partner Jackie Vullinghs described both to Anthropic as part of the way Airtree governs its use of Claude Cowork.